**`Resources` on `anthropic.BetaSessionNewParams` (Go SDK, Claude Managed Agents, beta)**

`Resources` lists what a new Managed Agents session mounts, as a slice of `anthropic.BetaSessionNewParamsResourceUnion`. Its `OfFile` variant points to `anthropic.BetaManagedAgentsFileResourceParams`, where `FileID` names an uploaded file and `MountPath` gives the path. The field goes to `client.Beta.Sessions.New` with `Agent` and `EnvironmentID`. Here `agent`, `environment` and `file` already exist.

```go
session, err := client.Beta.Sessions.New(ctx, anthropic.BetaSessionNewParams{
    Agent: anthropic.BetaSessionNewParamsAgentUnion{
        OfString: anthropic.String(agent.ID),
    },
    EnvironmentID: environment.ID,
    Resources: []anthropic.BetaSessionNewParamsResourceUnion{{
        OfFile: &anthropic.BetaManagedAgentsFileResourceParams{
            FileID:    file.ID,
            MountPath: anthropic.String("/data.csv"),
        },
    }},
})
if err != nil {
    panic(err)
}
```